The `sonnet` alias is what a few supporting steps of a Claude Security plugin scan use in place of the Claude Code session's model. On a third-party provider, such as Amazon Bedrock, Google Cloud's Agent Platform, or Microsoft Foundry, that alias can resolve to a different version than it does on the Anthropic API. If your account can't use the version it resolves to, pin your model versions, including `ANTHROPIC_DEFAULT_SONNET_MODEL`.